The `use-case-triage` skill, part of the privacy-legal plugin in Anthropic's claude-for-legal GitHub repository, classifies a data processing activity as PROCEED, PIA REQUIRED, DPIA MANDATORY or STOP. It lists five edge cases that neither let an activity skip triage nor automatically earn it PROCEED. Four are claims a user might make: "it's anonymized", "we already do something similar", "just a pilot" and "the vendor handles all the privacy". The fifth is the generation of inferred data or derived attributes about individuals. A PIA is a Privacy Impact Assessment, and a DPIA is the assessment that GDPR makes mandatory in some cases.